**Q: When does Claude Code actually use the HKCU registry policy? Does it work from WSL too?**

The `Settings` value under `HKCU\SOFTWARE\Policies\ClaudeCode` is the lowest-ranked managed source. It is available on Windows. On WSL it counts only when `wslInheritsWindowsSettings` is set in two places: the HKLM registry or the Windows managed settings file must turn it on, and the HKCU value must set it too.

Claude Code selects HKCU only if both of these hold:

- No admin document is present above it. A document in remote settings, MDM or OS-level policy, or managed settings files is present, for instance, when it sets a policy key to something other than `null`.
- No host-supplied parent settings supply a restrictive key.

HKCU is user-writable, so it isn't an admin source.